trade-study-report, in the Claude for Manufacturing plugin, requires no connector and no CAD backend. It can run entirely from a filled-in trade study matrix and pasted figures. Richer inputs are optional: it reads the matrix and analysis results from Microsoft 365 documents, uses a variant manifest from the design-space-explore skill when one exists, and takes cost from the plant's ERP system, either Oracle NetSuite or Infor M3, when that system is connected.